For a meetup talk, the developer of a bakery's order-taking bot is making a slide about how the API trims stale inventory lookups from long chats. The slide template has a data-handling row, and she has filled both boxes with a check mark.

Only one box earns it. The feature is context editing, a Claude Platform beta that clears selected content from conversation history when a `/v1/messages` request includes `context_management`. Its two data-handling statuses differ:

| Program | Context editing status |
| --- | --- |
| Zero data retention | Eligible, with restrictions that apply to Covered Models |
| HIPAA | Not eligible |

Her corrected slide keeps the zero data retention check mark, adds the Covered Models restriction beside it, and marks HIPAA as not eligible. It also names what the statuses apply to: `/v1/messages` with `context_management`.